**Decision guide: what to keep and what to cut**

The metrics-review skill, part of Anthropic's product-management plugin, puts limits on how many goals, dashboard metrics and follow-ups a product team should carry.

**If the list of OKRs (Objectives and Key Results) is long,** reduce it. The skill warns against having too many and considers 2-3 objectives, each with 2-4 Key Results, to be plenty.

**If a Key Result counts features shipped or tasks completed,** it measures an output. The skill says that Key Results should measure outcomes instead, meaning user behavior and business results.

**If the product dashboard is crowded,** narrow it to the 5-10 metrics that matter. A dashboard with 50 metrics helps no one, according to the skill, and everything beyond the short list goes in a detailed report.

**If it is unclear whether a metric belongs on the dashboard,** ask whether the team can influence it. The skill's rule is that a metric the team cannot act on does not belong on the product dashboard.

**If the Monthly Metrics Review raises many topics,** pick 1-3 areas to investigate or invest in. This 30-60 minute session for the product team and key stakeholders covers the full scorecard of L1 metrics (the product's health indicators) with month-over-month trends and progress against quarterly OKR targets. It also asks whether newer cohorts are performing better, how recent launches are performing and whether user segments are diverging.

**If that review reveals new information,** the skill says to update priorities.